Quick answers "that stay true to the brand's styling" were the result claimed for J.Crew's division of work among Claude models in Style Advisor, its AI stylist launched on November 12, 2026. By that account, J.Crew's team "used a frontier model to build the experience and faster, more efficient models to run it." The claim came from Anthropic's Chief Commercial Officer, Paul Smith.